**Speed is the goal, so I only listed Claude models smaller than ours for the latency sweep, plus some older ones. Good list?**

It needs changes at both ends. Include every current-generation model that your account can call, above your present model as well as below. Older models belong only if your project runs one now or you specifically want one tested.

Cross each model with every effort level that it accepts and with the thinking settings that it accepts: on, off, and up-front thinking off. Read the accepted values per model from the current Models Overview, Effort Parameter and Thinking documentation. Each model, effort and thinking combination is one configuration to run on your eval. Hold every other lever at its baseline (current) setting during this sweep.